**Method calls instead of constructor arguments**

In two languages, replacing an environment value for Claude Models on Google Cloud (Anthropic managed) is done by chaining methods onto a builder. Both beta clients offer `.project()`, but the workspace method differs. Rust uses snake_case, as in this fragment:

```rust
google_cloud::ClientBuilder::from_env()
    .project("fleet-monitor")
    .workspace_id("wrkspc_...")
```

Java writes `.workspaceId()`, and it attaches both calls to `GoogleCloudBackend.builder().fromEnv()`. In either language the chained value takes precedence over the environment variable.